While moving a recipe-suggestion app from Amazon Bedrock to Claude Platform on AWS, a developer finds a small helper that glues `anthropic.` onto the front of every model name. Since the new service also runs through AWS, keeping the helper looks reasonable.

The helper should be removed. Claude Platform on AWS, which is Anthropic-operated access to Claude through AWS infrastructure, takes the bare first-party model IDs, such as `claude-opus-5-6` and `claude-sonnet-5-6`, with no provider prefix. The `anthropic.` prefix belongs to model IDs on Amazon Bedrock, the separate service that AWS runs. In Python, the recipe app's request names the model like this:

```python
from anthropic import AnthropicAWS

client = AnthropicAWS()  # region and workspace ID from the environment
client.messages.create(
    model="claude-sonnet-5-6",
    max_tokens=1024,
    messages=[{"role": "user", "content": "Suggest a dinner using leeks and rice."}],
)
```